# How to Build and Apply a Precedent Transactions Set

Precedent transactions analysis values a company from the prices paid for similar companies in mergers and acquisitions (M&A). These steps follow `valuation-methodologies.md`, a reference file of the initiating-coverage skill in the equity-research plugin of Anthropic's anthropics/financial-services repository.

**1. Tabulate the deals.** Give each transaction a row with its date, target, acquirer, deal value, EV/Revenue, EV/EBITDA, premium and rationale. EV is enterprise value, and EBITDA is earnings before interest, taxes, depreciation and amortization. A final row holds the medians of the multiples and the premium. The reference's illustrative table looks like this:

| Date | Target | Acquirer | Deal Value | EV/Revenue | EV/EBITDA | Premium | Rationale |
|---|---|---|---|---|---|---|---|
| Q1'24 | CompX | BuyerA | $5.0B | 4.0x | 14.0x | 35% | Market consolidation |
| Q3'23 | CompY | BuyerB | $3.5B | 3.5x | 12.5x | 28% | Strategic fit |
| Median | - | - | - | 3.8x | 13.0x | 31% | - |

**2. Expect higher multiples.** Deal multiples typically exceed those of trading comps (similar publicly traded companies), since they include a control premium, the amount paid over the target's unaffected share price.

**3. Consider adjusting the multiples.** Five factors are named:
- Market conditions: bull or bear market, and the level of M&A activity.
- Deal structure: a strategic or a financial buyer.
- Synergies: deals with high synergies command premiums.
- Competitive dynamics: one bidder or several.
- Time value: older transactions are less relevant.

**4. Apply the result to the target company.** Adjust for differences in why each deal was done, compare the market conditions at the time of the deals with those of today, and give recent transactions heavier weight.